A maintainer of a mature media library has years of security fixes in the project's history and a limited afternoon. Asking a model to find any bug at all feels too open-ended to him.

One team quoted in Anthropic's "Using LLMs to secure source code", the May 27, 2026 guide to working with Claude Opus, started from history. They reviewed hundreds of past CVE and security-fix commits (a CVE is a publicly catalogued vulnerability) and distilled them into "bug-shape" hints. They then asked the model two questions: was the fix complete, and was it applied everywhere else? The team found three exploitable issues in an hour.

In their words: "'What have people exploited in the past' is sometimes a much easier cheat-code towards success than 'find me vulnerabilities in this codebase.'" The result is one team's account.